**Q: Mid-conversation model switch, Opus 4.8 to Fable 5.2. Is the earlier reasoning lost?**

It carries over. Claude Fable 5.2 can read the `thinking` blocks (the content blocks that hold a model's reasoning) that Claude Opus 4.8 produced in earlier turns. A Messages API conversation that began on `claude-opus-4-8` and continues on `claude-fable-5-2` therefore retains that reasoning.

Keep those blocks in the history you send. From the switch onward, pass `thinking` blocks back unchanged on every turn, empty ones included, and keep the history append-only, since editing earlier turns invalidates thinking blocks on Claude Fable 5.2.

Don't assume that every switch preserves reasoning. If a router or fallback later moves the conversation from Claude Fable 5.2 to Claude Opus 5, the turns after that move run without Claude Fable 5.2's thinking blocks.